# Fill-in exercise: the shortest script that follows a child thread

Complete five blanks in a Python SDK script for Claude Managed Agents (beta, header `managed-agents-2026-04-01`). The script should print a subagent's reply as it is generated, using event deltas, the opt-in live preview of response text.

1. A thread is a child when its ______ field is not null.
2. The method that opens a thread's stream is ______.
3. Its positional argument is ______, and the session ID travels as ______.
4. The text of a fragment is found at ______.
5. The loop stops on ______.

## Solution

```python
child_thread = next(
    thread
    for thread in client.beta.sessions.threads.list(session.id)
    if thread.parent_thread_id is not None
)

with client.beta.sessions.threads.events.stream(
    child_thread.id,
    session_id=session.id,
    event_deltas=["agent.message"],
) as stream:
    for event in stream:
        match event.type:
            case "event_delta":
                print(event.delta.content.text, end="")
            case "agent.message":
                print()
                for block in event.content:
                    if block.type == "text":
                        print(block.text, end="")
                print()
            case "session.thread_status_idle":
                break
```

## Remarks

On blank 1, only the primary thread has a null `parent_thread_id`.

Blanks 2 and 3 contrast with the session-level call, `client.beta.sessions.events.stream(session.id, event_deltas=["agent.message"])`, in which the session ID is positional. The thread method's name contains `events`, but the HTTP path does not: it ends in `/threads/{thread_id}/stream`, and no `/threads/{thread_id}/events/stream` endpoint exists.

For blank 4, printing each fragment directly means that no accumulator helper is involved. The script still prints the text blocks of the buffered `agent.message` afterward, since deltas can be shed under load and the buffered event is the authoritative version.

Blank 5 is `session.thread_status_idle`, emitted when this thread finishes its turn and goes idle. A session-level loop breaks on `session.status_idle` instead.